An email going out, a social media post appearing, a form being submitted or a message reaching someone in the user's name each starts with a click on an action button. Buttons labeled "send," "publish," "post," "submit," or something similar wait for the user's approval before Claude clicks them. Asking first for these actions is how Claude in Chrome, available to paid plan users, operates in the browser.